**Dropping a redundant entry from your SDK of choice**

Two memories that say the same thing take up two of the 10,000 places in a Claude Managed Agents memory store (beta), so one can go. A Rust program removes it with `client.beta().memory_stores().memories().delete()`, Java uses `client.beta().memoryStores().memories().delete()`, and PHP uses `$client->beta->memoryStores->memories->delete()`. Ruby shares Python's method name:

```python
client.beta.memory_stores.memories.delete(
    mem.id,
    memory_store_id=store.id,
)
```

Underneath, all of these reach `DELETE /v1/memory_stores/{memory_store_id}/memories/{memory_id}`.